# Decision Guide: Notebook or Runnable App for `multiagent` and `event_deltas`

A developer who wants to study the `multiagent` and `event_deltas` features of Claude Managed Agents, Anthropic's hosted runtime for stateful, tool-using agents, can choose between two kinds of example in two Anthropic GitHub repositories. The split between the repositories follows format. Notebook demos stay in anthropics/claude-cookbooks, and runnable apps belong in anthropics/claude-quickstarts. That rule is why the road trip planner, which is an app and not a notebook, was moved from the first repository to the second.

**Choose claude-cookbooks if you want notebook form.** Two notebooks there cover the same `multiagent` and `event_deltas` features as the road trip planner:

- `CMA_coordinate_specialist_team.ipynb`
- `CMA_watch_subagents_live.ipynb`

In these file names, CMA stands for Claude Managed Agents.

**Choose claude-quickstarts if you want an app to run.** The road trip planner there describes its resources in YAML under the `agents/` directory. Those resources are two agents, one environment and one vault. They are created with the `ant` CLI and this script:

```bash
./agents/setup.sh
```

The deciding question is therefore how you want to work. The two features appear in both places, so a reader who prefers notebooks can stay in claude-cookbooks, and a reader who wants to see them inside a runnable application goes to claude-quickstarts.